**Our app lets people paste in huge chunks of text. Before I ask Claude to respond, can my Python code check how many tokens that text amounts to?**

Yes. The Anthropic Python SDK has a separate method, `client.messages.count_tokens()`, for counting tokens ahead of a request. Give it the `model` and the `messages` you plan to send, then read `input_tokens` on the object that comes back:

```python
from anthropic import Anthropic

client = Anthropic()

count = client.messages.count_tokens(
    model="claude-opus-5-6",
    messages=[{"role": "user", "content": "Hello, world"}],
)
print(count.input_tokens)  # 10
```

For your app, replace `"Hello, world"` with the pasted text and compare `count.input_tokens` against whatever threshold you choose. If it passes, go on to `client.messages.create()` with the same messages.